**Is bring-your-own-key tied to EFS, or can we use it while staying on Anthropic's storage?**

Both setups support it. On Claude Platform the feature is called a customer-managed key: your data is encrypted using a key that your organization holds in its own key management service.

With Enterprise Frontier Safeguards (EFS), the beta Zero Data Retention offering for eligible organizations, Sealed Safety Data (prompts, responses, and model reasoning, encrypted in Anthropic's format) goes to your own bucket. Using your key is the recommended choice there, and an Anthropic-managed key is the alternative.

On Anthropic-managed storage, the customer-managed key is one of the options in Enterprise Data Controls. Adding your key there doesn't put the workspace on EFS, since EFS requires a bucket that you own.